**Q: I'm new to this. What do I pip install to use the Claude Agent SDK from Python, and does my Python version matter?**

Install the package named `claude-agent-sdk`:

```bash
pip install claude-agent-sdk
```

The version does matter. The Claude Agent SDK for Python requires Python 3.10 or later, so upgrade first if your interpreter is 3.9 or older.

The install name and the import name are spelled differently. You type hyphens for pip, but the module in your code uses underscores, `claude_agent_sdk`:

```python
from claude_agent_sdk import query, ClaudeAgentOptions
```

Here `query` is the async function that sends a prompt to Claude Code, and `ClaudeAgentOptions` is the object that holds your settings. Both come from that one package.